The `content-creation` skill in Anthropic's marketing plugin lays out a blog post in five parts. First comes a clear, benefit-driven headline containing the primary keyword, aiming for 60 characters or less for SEO. An introduction of 100-150 words follows, then 3-5 body sections. The conclusion runs 75-100 words, summarizes key takeaways, reinforces the main message and includes a call to action. The fifth part is a meta description under 160 characters that includes the primary keyword and compels the click.